An irrigation advisor for orchard owners has a home-made lookup table: simple watering questions get no reasoning allowance, and drought planning gets a large fixed number of reasoning tokens. The developer is moving the advisor to Claude Sonnet 5.6 and wonders which numbers to put in the table now.

That table reflects extended thinking, the manual `budget_tokens` mode of earlier models. Claude Sonnet 5.6 uses adaptive thinking instead, in which the model itself decides how much to think. It is always on, so the "no reasoning" row has no counterpart.

The developer still has a control, the effort parameter, which steers how deep the thinking goes. On the Claude API, Claude Sonnet 5.6 uses `medium` effort when a request sets nothing. The lookup table can map each question type to an effort level rather than a token count.